**NOL checks in the 3-statement-model skill: what are they?**

The formula reference of the 3-statement-model skill (model-builder plugin, Anthropic's anthropics/financial-services repository) has four checks on net operating losses (NOL):

```
NOL Utilization Cap:    = NOL Utilized ≤ EBT × 80%       (must be TRUE for post-2017)
NOL Non-Negative:       = Ending NOL Balance ≥ 0         (must be TRUE)
NOL Starting Balance:   = Beginning NOL (Year 1) = 0     (must be TRUE for new business)
NOL Accumulation:       = NOL increases only when EBT < 0 (losses generate NOL)
```

EBT is pre-tax income. For post-2017, NOL utilized cannot exceed 80% of EBT. The ending balance cannot be negative. A new business starts Year 1 with zero NOL. The balance grows only when EBT is below zero, since losses generate NOL.